**Does `cma-server-admin login` take a plain HTTP address? And where are its options listed?**

Plain HTTP works only for three hosts. `cma-server-admin login` is the command that signs a developer in to a self-hosted Claude Managed Agents server through an identity provider, and the server URL you give it must use `https://`, unless it is `http://` to `localhost`, `127.0.0.1`, or `::1`. A server on any other host needs an HTTPS URL, as in this call from the top of the extracted archive:

```bash
./cma-server-admin login https://cma.example.com
```

To see the other flags that the command accepts, add `-h` to the `login` command.